Twenty distinct specialists is the most that one coordinator in Claude Managed Agents (beta) can list as delegates. The number counts unique agents, not running workers. A coordinator with ten files to summarize can spawn ten copies of a single listed summarizer, since each rostered agent may be spawned many times, within the session's cap of 25 child threads (idle threads count). Those 20 slots are the entries of `predefined_agents`, found under `subagents` in the agent's `multiagent` block of type `multiagent_20261001`.